A Claude reply can end before the turn is complete because it hit `max_tokens`, ran into the server timeout or stopped with `pause_turn`. To get the complete output from one call, as one response, an application on the Anthropic TypeScript SDK can let the SDK resume such turns automatically. The tool for this is `betaAutoResumeMiddleware`. Batches, `countTokens()` and any request that sets `thread` are not covered by it. Those requests also go out without the `resumption-2026-10-08` beta unless you list it in `betas` yourself.